**I figured Transcripts stay in our Case bucket indefinitely, since it's our own cloud storage. Can I count on rereading one whenever I like?**

No. Transcripts in Enterprise Frontier Safeguards (beta) expire. A Case bucket is the bucket in your cloud account where Anthropic writes readable Safety Cases and Transcripts, but you shouldn't treat it as a permanent archive for them.

If you expect to need a Transcript later, for example one that you are using to investigate a Safety Case, save it yourself while it's still available. Be careful about putting these Transcripts into Claude or another AI model, because doing so can lead to another Safety Case.